A junior administrator, Noor, signs in to the VM behind her team's Claude Code runners, runs the proxy's diagnostic command from her own login, and gets a screen of failures while sessions seem to work.

The command is `claude self-hosted-agent-proxy doctor`, a health check for the self-hosted Agent Proxy. From a person's own login it reports failures that are expected there. It should be run as the proxy's account, by the full path of that account's `claude`.

Noor's unit, the proxy's systemd service file, sets `SELF_HOSTED_AGENT_PROXY_KEY_FILE`. On a VM where that is set, she passes the same path with `--key-file <path>`:

```bash
sudo -u agent-proxy -H /var/lib/agent-proxy/.local/bin/claude self-hosted-agent-proxy doctor --key-file /etc/agent-proxy/agent-proxy-key
```

This run gives results that reflect the proxy's own account.